**The session events endpoint in Claude Managed Agents (cURL / raw HTTP)**

`POST https://api.anthropic.com/v1/sessions/$SESSION_ID/events` is the endpoint through which a client sends input to a Claude Managed Agents session. Managed Agents is a beta, so requests carry the header `anthropic-beta: managed-agents-2026-04-01`. The JSON body holds an `events` array, and each item's `type` says what kind of input it is. The endpoint accepts `user.message`, `user.custom_tool_result` and `user.tool_confirmation` events.

```bash
curl -X POST https://api.anthropic.com/v1/sessions/$SESSION_ID/events \
  -H "Content-Type: application/json" \
  -H "x-api-key: $ANTHROPIC_API_KEY" \
  -H "anthropic-version: 2026-10-21" \
  -H "anthropic-beta: managed-agents-2026-04-01" \
  -d '{"events": [{"type": "user.message", "content": [{"type": "text", "text": "Review the auth module for security issues"}]}]}'
```